**Finding a Zoom Team Chat sample by what it demonstrates**

For an AI chatbot that uses Anthropic Claude, Zoom's sample is zoom/zoom-chatbot-claude-sample, called Claude Chatbot. Scheduled alerts with Oracle ERP appear in zoom/zoom-erp-chatbot-sample (ERP Chatbot). Image search with a database is shown by zoom/unsplash-chatbot (Unsplash Chatbot), and a full create-read-update-delete application by zoom/task-manager-sample (Task Manager). These four appear beside the Chatbot Quickstart in build-zoom-team-chat-app, a skill of the partner-built Zoom plugin in Anthropic's knowledge-work-plugins repository. An analysis of 10 official samples is in that skill's references/samples.md.